At an architecture firm, a developer building a weekly operations report wants a count of how often staff requests to Claude were blocked. She considered asking colleagues to tell her whenever it happened, which would miss cases.

The firm is a Claude Enterprise organization using Inference hooks, a feature only such organizations have. With it, Anthropic sends each governed request to the firm's own AI security server, which returns an allow or deny verdict. Anthropic already keeps the record she wants: every denial is recorded in the Activity Feed as a compliance activity named `inference_hooks_request_denied`. Each of those activities carries the `reference_id` that the firm's server returned with its verdict.

For the report, she collects the `inference_hooks_request_denied` activities for the week and counts them. The `reference_id` on each one points back to the value her own server supplied.